"Which settings do I put in the task definition, and do we need a new secret?" A cloud operations engineer at a grocery chain asks this while preparing a container for an agent built on the Agent SDK runtime in Anthropic's commerce-agents repository, aimed at the AWS Bedrock Invoke API.

One variable is required: `CLAUDE_CODE_USE_BEDROCK=1`. It tells the Claude Code CLI, which the SDK starts, to use Bedrock's Invoke API. Credentials come from the AWS standard credential chain. The model must be named by an inference-profile id; the deployment guide's Bedrock example uses `us.anthropic.claude-sonnet-5-5`. `ANTHROPIC_BEDROCK_BASE_URL` is optional.

```python
options, toolset = make_options()
options.env.update({"CLAUDE_CODE_USE_BEDROCK": "1", "AWS_REGION": "us-east-1"})
options.model = "us.anthropic.claude-sonnet-5-5"
```

Bedrock's Mantle endpoint is a separate target with its own switch, `CLAUDE_CODE_USE_MANTLE=1`.